**Q: For a monthly connector report I've been calling the API once per day and stitching the results together. Is there a better way?**

There is. On the Claude API's beta Get Connector Usage endpoint, `starting_date` turns on rollup mode, which returns one row per entity aggregated over the whole date range:

```
GET /v1/organizations/analytics/connectors?starting_date=2026-03-01&ending_date=2026-04-01
```

`starting_date` is a UTC date in YYYY-MM-DD format, it is inclusive, and it can be no earlier than 2026-01-01. Since `ending_date` is exclusive, this request covers all of March 2026. Leave `date` out, because the single-day `date` parameter and `starting_date` can't be combined. You need a Claude Enterprise organization and an API key with the `read:analytics` scope.